**Is there a Claude plugin that turns a plain description of a circuit into a drawing? I'm new to electronics and would like something I can print and build from.**

Circuit Diagram Maker, a plugin listed in the Claude marketplace, does this kind of drawing. You describe the circuit, and Claude draws its diagram, showing the parts, their values and the wires with the usual symbols. The result is a file to print. The listing gives the range as "from a battery with an LED to an Arduino with sensors." One warning bears on your plan to build from the printout: the listing states, "The drawing is not tested or checked for safety."